**Reusing context in standalone calls and in conversations**

Some Claude API applications send independent one-question requests about a fixed document, while others hold a back-and-forth conversation that grows over many turns. Both kinds can save context and reuse it instead of treating every request as entirely new. One feature covers the two cases: prompt caching, which is usable within a single turn as well as across a multi-turn conversation.